**I thought Claude Code Review only looked at a pull request once, when it's opened. Why is our new repo getting reviewed again and again?**

That's the starting setting. Every repository you add to Code Review begins set to review after every push, and of the available options that one runs the most reviews. Since more frequent reviews raise spend, you may want to change it. An Owner or Claude Ship admin can do so in Organization settings > Claude Ship on claude.ai through the repository's Review runs setting. "Once after PR creation" reviews a pull request when it's opened, reopened, or marked ready for review, and "Manual (@claude review)" runs a review on request.